A junior developer at an airline wires up a "Chat with us" button in the company's Android app. He taps it and no chat window appears. He had copied the setup from a colleague's scheduled-callback feature.

The Android troubleshooting guide in the Zoom plugin, a partner-built Claude plugin in the anthropics/knowledge-work-plugins repository, addresses this for the Zoom Contact Center Android SDK. When the video or chat UI does not open, it says the cause is the wrong identifier type in `ZoomCCItem`. Two identifier types exist in the guide, and each goes with particular features:

- `entryId` is for chat, video and ZVA.
- `apiKey` is for scheduled callback and campaign.

Because the copied setup served a scheduled callback, it uses `apiKey`. A chat button needs `entryId`, so he changes the identifier in his `ZoomCCItem` to `entryId`.